Claude, Anthropic's AI assistant, can be used through a free account created at claude.ai. This is how learners in the Claude Academy course "AI Fluency for small businesses" can get the language model access that the course calls for. No paid subscription is required to complete the course activities, and other AI chatbots may be used instead if the learner prefers them.